`enabledInChat` is the field that the `/pre-meeting` skill in Anthropic's Claude for Financial Advisors plugin tells Claude to read when `ListConnectors` returns entries; `connected` is not the one to rely on. An entry with `connected: true` and `enabledInChat: false` is authenticated but switched off for the current chat, so Claude tells the advisor they can enable it there instead of reporting it as unconnected. A `connected` value that is missing or `null` means unknown, not disconnected.